**Q: I figured Anthropic's consumer privacy pages were only about settings. Is there anything on legal matters, like someone using Claude who I think is infringing my copyright?**

There is. The Consumers collection of the Anthropic Privacy Center (privacy.claude.com), which covers Claude Free, Pro and Max plans, includes legal and rights topics. For your situation, open "I think a user is infringing my copyright. How do I report it?". Two further articles belong to the same area. "What is Anthropic’s policy for handling governmental requests for user information?" concerns how Anthropic deals with governments asking for user information, and "Privacy rights requests relating to Anthropic’s training data" concerns privacy rights requests about the company's training data.